A weather app turns raw forecast numbers into a one-line morning briefing. Its developer wanted every briefing to open the same way, so the code writes the first few words of Claude's answer itself and lets the model carry on from there. The app is about to move to Claude Sonnet 5.6.

That trick is called prefill, and it needs attention before the switch. Prefill is one of the request settings that can return a 400 error on Claude Sonnet 5.6 (`claude-sonnet-5-6`), so a briefing request that still contains it may be rejected. The model's migration guide covers it under "Request requirements": https://platform.claude.com/docs/en/models/sonnet-5-6/migration-guide#request-requirements. To have Claude check the project for breakages without changing anything, the developer can use this prompt:

```text
/claude-api list what breaks moving to claude-sonnet-5-6. Don’t edit code.
```